`timeout`, the per-attempt time limit in the Anthropic TypeScript SDK, covers different spans depending on the request. On a non-streaming request, the Claude API sends headers only when the response is complete, so the limit includes the whole time spent producing the response, along with reading the response body. On a streaming request or a file download, it applies only to the wait for the response headers and does not end a stream that has already started.